The grading spot-check is done before hill-climbing a Claude-powered app, meaning before the rounds of editing and re-running a fixed eval. It covers a handful of the lowest-scoring baseline cases. For each, the reviewer reads the model's actual output, the reasoning of the judge that graded it, and the expected value, asking whether the grade was fair and the ground truth correct. Skipping it risks rounds spent on harness fixes for what is really a measurement error.